# Worked Example: Reviewing an Account With the Zoho CRM Connector for Claude

Zoho CRM is a cloud platform that combines sales, marketing, and customer service. Teams manage leads, contacts, accounts, and deals there, alongside Blueprint for structured sales processes, workflows and Cadences for automated follow-ups, and Zia for AI insights. This example follows a sales representative who uses the Zoho CRM connector to review one account through Claude.

1. **Signing in.** The representative signs in through OAuth. From then on, each action Claude takes follows the representative's Zoho CRM role and permissions.

2. **Looking at structure.** She asks which fields describe a deal. Exploring modules and field schemas belongs to the connector's insights capability.

3. **Querying.** Next she asks for a filtered and sorted list of deals. The connector lets Claude query standard and custom modules with COQL, with filtering, sorting, grouping, and pagination available.

4. **Following related records.** She picks one account and asks for the contacts and deals under it. Work with related records falls under record management.

5. **Making changes.** One contact is out of date, so she asks Claude to update the record. Record management covers create, read, update, and delete in any module, as well as bulk operations when many records need changing.

Step 5 depends on her permissions. If her account does not allow the edit, Claude cannot make it, because Claude can only do what the user's account allows.